A code-review tool holds long conversations with Claude about a repository. Its developer estimates remaining room by counting visible words, and she tries to cache history by marking the reasoning part of a reply. The marked request fails with a 400 error.

Claude's thinking, returned as thinking blocks on the Claude API, counts against the context window, so her planning must include it. Visible text understates thinking: output tokens count the full thinking, while the response shows a summary or nothing. The field `usage.output_tokens_details.thinking_tokens` reports the share spent on it.

Thinking also interacts with prompt caching. A thinking block can't carry a cache breakpoint, so she puts `cache_control` on a later block, and the thinking before it is cached with it. Some changes invalidate the prompt cache, which is worth checking if cache hits disappear.